**Q: Since Email Agent Demo listeners are TypeScript, I'd call mine `packageTracking.ts`. That follows the convention, doesn't it?**

It doesn't. The listener-creator skill in Anthropic's Email Agent Demo tells Claude to name listener files in kebab-case, meaning lowercase words joined by hyphens, with a name that matches the listener's purpose. Your file would be `package-tracking.ts`, which happens to be one of the skill's own examples. The full set it gives is:

- `boss-urgent-watcher.ts`
- `auto-archive-newsletters.ts`
- `package-tracking.ts`
- `daily-summary.ts`

Each name says what the listener does: watching for urgent mail from a boss, archiving newsletters, tracking packages or producing a daily summary. The files go in `agent/custom_scripts/listeners/`.